`client.beta.organization` gives code access to Anthropic's Admin API, which manages members, workspaces, API keys and other parts of an organization. Every Anthropic SDK has it, whatever the language, in releases from August 26, 2026 on. The command-line counterpart in the `ant` CLI is `ant beta:organization`. The legacy usage and cost reports are an exception: they aren't in the SDKs and are called with raw HTTP.

```text
SDK: client.beta.organization
CLI: ant beta:organization
```